**Bringing back earlier or deleted memory content**

After a bad edit or an accidental deletion in a Claude Managed Agents memory store (beta cross-session storage), earlier text is recoverable provided its snapshot, called a memory version, has not been removed. No restore endpoint exists, so fetch the version and save its `content` yourself. A memory that still exists takes `memories.update`, while a deleted one needs `memories.create`, as in this Python example where `version_id` identifies the snapshot in `store`:

```python
version = client.beta.memory_stores.memory_versions.retrieve(
    version_id, memory_store_id=store.id
)
client.beta.memory_stores.memories.create(
    store.id, path="/preferences/formatting.md", content=version.content
)
```